**Q: I figured context compaction helps any long iterative job. My Claude agent revises its work over many rounds, and each round relies on the precise details of all the earlier ones. Good candidate?**

It isn't. SDK-based context compaction (the `compaction_control` parameter in the Claude Agent Python SDK) discards the history at a token threshold and keeps only a summary, so some details get compressed or omitted. The November 24, 2025 Claude Cookbook tutorial lists highly iterative refinement among the cases to avoid: tasks where each step critically depends on exact details from all previous steps. Iteration alone is not the problem. Compaction works well when steps can build on summaries, as with independent support tickets. This advice concerns the SDK-based feature; for Opus 4.6, the tutorial recommends server-side compaction.